Model selection can be made on other grounds when an application needs Claude to attribute answers to its own documents. A knowledge base assistant on `claude-haiku-5-5` and a research tool on `claude-opus-4-7` both have access to the same citation mechanism for supplied text, since it is available on every model. That mechanism is the search results feature of Claude Platform, used by sending `search_result` content blocks.